**What happens when a supplier gives a validity period instead of an expiry date?**

In the claude-for-manufacturing plugin's supplier-bid contract, the `validity_until` field on the supplier bid record takes the stated date when there is one. When the supplier states a period instead, that period is converted to a date in code, counting from `received_at` (the time the bid was received), and it is shown both ways, as the period and as the date. The record carries two other commercial terms as stated: the minimum order quantity in `moq` with its unit in `moq_uom`, and `freight_basis`, the Incoterm or freight term. `validity_until`, `moq` and `freight_basis` can each be null.